A January fiscal year-end puts Q1 in February-April, Q2 in May-July, Q3 in August-October and Q4 in November-January, the calendar that Anthropic's earnings-analysis skill workflow (anthropics/financial-services) gives for Walmart. A September fiscal year-end puts Q1 in October-December, Q2 in January-March, Q3 in April-June and Q4 in July-September, which the same workflow gives for Apple. Claude is told to understand such calendars to interpret a reported quarter correctly.